When Claude Code traffic passes through an LLM gateway, the operator may want to know which requests belong to the same user prompt. Release 2.1.283, dated September 25, 2026, made that grouping possible by extending the gateway hint headers. You have to opt in with `CLAUDE_CODE_GATEWAY_HINT_HEADERS=1`. The header that the release added for this grouping is named `x-claude-code-prompt-id`.